**Runbook review: "On a 403, rotate the API key"**

A team that uses the Safety Cases API on both Claude Platform and Claude Models on Google Cloud (Anthropic managed) drafted this rule for message reads, its requests to read a flagged message: "If the read fails with 401, 403, or 404, rotate the Developer API key and retry until it works." The reviewer left four comments.

**The credential type is wrong.** On Claude Platform, message reads take an access token for flagged messages. A Developer API key makes every read return 404. The rule should also tell the operator to unset `ANTHROPIC_API_KEY` and `ANTHROPIC_AUTH_TOKEN` if other credentials are stored in them.

**Replacement is the remedy for 401.** That code signals an invalid, expired, or revoked credential, and getting a new one is correct there.

**The 403 branch depends on the platform.** On Claude Models on Google Cloud (Anthropic managed), as on Claude Platform on AWS, a 403 calls for checking the setup against every step for getting access. On Claude Platform, the operator verifies the token's `flagged_messages:read` scope, the admin role of its user or service account, and the IP allowlist if the organization has one.

**Endless retries ignore the deadline.** A Safety Case needs a response within its 7 days, even if a message never becomes readable. The runbook should add the fallback: look for the Transcript in the workspace's Case bucket if it has one, and use the team's own logs when no Transcript exists.